**How can I describe an image in Claude Docs for readers who can't see it, using only keys?**

Add alt text, which is a written description of the image.

1. Move the cursor onto the image with the arrow keys to select it. Don't type yet, because typing replaces a selected image.
2. Press Cmd+F6 (Ctrl+F6 on Windows) to move to its buttons.
3. Use the Left or Right arrow to reach "More actions," and press Return (Enter on Windows).
4. Move to "Edit alt text" with the Down or Up arrow, and press Return.
5. Type the description, then press Return to save or Escape to cancel.